Paying 2.5%, 5% or 10% of a model's base input price for tokens read from the cache depends on which Claude model serves the request. The 2.5% rate belongs to Claude Fable 5.1 and 5.2 and to Claude Mythos 5.1 and 5.2. The 5% rate covers Claude Sonnet 5.5 and 5.6 and Claude Opus 5.5 and 5.6. Claude Opus 5 is at 10%, so its $5 per million input tokens becomes $0.50 per million cached tokens read. This charge is the cache read price of prompt caching.